An IT administrator keeps an internal catalogue of the add-ons that colleagues connect to Claude. The customer team has asked for one that brings their client data into conversations, and the catalogue form has a field for the exact names of the tools it provides.

The add-on is Cora, a plugin in the Claude Marketplace that connects a company's customer operation to Claude. Its listing shows six tools, and he copies them as written:

```
activate_skill
call_tool
list_custom_skills
load_custom_skill
search_tools
whoami
```

Three of the names refer to skills: `activate_skill`, `list_custom_skills` and `load_custom_skill`. Two refer to tools, `call_tool` and `search_tools`, and the sixth is `whoami`. He takes care with the similar pair, since `list_custom_skills` is plural and `load_custom_skill` is singular, and enters six as the tool count for Cora.